**Q: The differentiation skill asks whether I want a draft. If I ignore that and only answer the question about my state, I get the full set, yes?**

Yes, the full set is the default. Step 4 of Anthropic's k12-lesson-differentiation skill offers a choice between a classroom-ready set (teacher plan plus three tier documents, editable and printable) and a quick draft. The options read "Go ahead and build it" and "Quick draft first". The offer is its own separate question, asked alongside any questions that come before Step 2 (state, source lesson, learner needs), or alone if nothing else needs asking. Any reply that doesn't select or ask for the draft runs Steps 2–3, standards grounding and the differentiation rules, then goes straight to Step 5, the output.